A developer building a sales-forecast tool for bakeries has been pasting the rows of a spreadsheet export into the first chat message. The prompts are huge and awkward, and she would rather hand the agent the actual file.

With Claude Managed Agents, a beta API, she uploads the file first and then refers to it by ID. In the Ruby SDK the upload call is `client.beta.files.upload`, and it takes the local file as a `Pathname`, so the script requires `pathname` beforehand:

```ruby
require "pathname"

file = client.beta.files.upload(file: Pathname("data.csv"))
puts "File ID: #{file.id}"
```

The `id` on the returned object is the file ID. It is the value that mounts the upload in a session: she passes it as `file_id: file.id` in a resource of `type: "file"`, either when creating the session or when adding a resource to one that is already open.